# Decision guide: getting Glob and Grep in Claude Code on macOS, Linux, and WSL

Claude Code's Glob tool finds files by name pattern, and its Grep tool searches file contents. Windows includes Glob in the default tool set. On macOS, Linux, and WSL, neither tool is present by default. Claude runs `find` and `grep` through the Bash tool instead (embedded `bfs` and `ugrep`), and hooks and permission rules receive those searches as `Bash` calls.

Choose a route by what you need on those three platforms:

| Need | Route | Result |
| :- | :- | :- |
| An exact tool list | Name `Glob` or `Grep` in `--tools` at startup | Only the ones you list |
| Both tools | Name either one in `--allowedTools` at startup | Both return |
| The same from the Agent SDK | Use the equivalent options | As with the flags |
| A session with no shell | Remove `Bash` with a deny rule, `--disallowedTools`, or `--restricted` | Glob and Grep return |
| One subagent | List `Glob` or `Grep` in its `tools` field and omit `Bash` | Listed tools, that subagent only |
| An agent-defined session | Run that subagent as the main session agent through `--agent` or the `agent` setting | Listed tools, whole session |
| Searches from code Claude writes | Use Code Mode | The code can call both by default |

Two cautions apply. An allow rule in a settings file does not restore either tool, even though `--allowedTools` does. Anyone who checks searches with `Bash` rules or hooks and then uses Code Mode should add checks for both Glob and Grep.